**Getting text that others can edit in front of Claude**

When your user wouldn't expect Claude to trust a file, its text belongs only in a `tool_result` block. Your code can supply the call itself:

```json
[
  { "role": "user", "content": "Run the tests again." },
  { "role": "assistant", "content": [
    { "type": "tool_use", "id": "toolu_app_agents_md_1", "name": "read_file", "input": { "path": "AGENTS.md" } }
  ] },
  { "role": "user", "content": [
    { "type": "tool_result", "tool_use_id": "toolu_app_agents_md_1", "content": "The file's text" }
  ] }
]
```

The result directly follows the call, and Claude answers afterward. Declare `read_file` on the first request or in a later system message, and answer Claude's calls to it. With preserved thinking on the Claude API, keep this app-written pair and append another, under a new `id`, per version.